The effort parameter is the control for thinking depth on Claude Fable 5.2 (`claude-fable-5-2`) and Claude Mythos 5.2 (`claude-mythos-5-2`) in the Claude API. It determines how deeply the model reasons, not whether it reasons. Both models run with adaptive thinking on at all times, so a developer tuning either one adjusts effort instead of looking for a way to enable or disable thinking.